**Claude Code says "This machine's managed settings require a first-party login." Why?**

*We use a gateway key. One colleague gets "Administrator policy requires a Cloud gateway sign-in" instead.*

Both messages point to managed settings that combine an LLM gateway credential (`ANTHROPIC_API_KEY`, `ANTHROPIC_AUTH_TOKEN`, or `apiKeyHelper`) with a forced-login key: `forceLoginMethod`, `forceLoginOrgUUID`, or `forceLoginGatewayUrl`. The wording tells you what the file contains. Your colleague's message, `Administrator policy requires a Cloud gateway sign-in`, appears when `forceLoginMethod` is set to `"gateway"` or when `forceLoginGatewayUrl` is set. Otherwise developers get `This machine's managed settings require a first-party login`, which is the one you saw. Ask your administrator to remove the forced-login keys, since they shouldn't be in managed settings next to a gateway credential.